# Decision guide: what the `/plugin` details pane tells you, and what to read next

Running `/plugin` in a Claude Code session and selecting a plugin opens its details pane. What you find there determines your next move.

**You see a trust warning.** It is not a verdict on this plugin. A pane opened from the **Discover** or **Marketplaces** tab shows the same warning for every plugin, whichever marketplace (plugin catalog) supplies it: plugins can run code with access to your files and shell, and Anthropic neither controls nor can verify the MCP servers, files, or other software they include. Additional text appended to it comes from `pluginTrustMessage`, if your organization set that in managed settings.

**Will install lists components.** The list covers commands, agents, skills, hooks, and MCP and LSP servers. It reveals a hook's existence but not the command that the hook runs. If Anthropic has no published component data for the plugin, the list may be only what the marketplace entry declares.

**Will install shows a note.** This is the other outcome when Anthropic has no published component data. `Components will be discovered at installation` marks a plugin stored inside the marketplace. `Component summary not available for remote plugin` marks one fetched from elsewhere.

In each case, read the plugin's files before installing. Select **Open homepage** or **View on GitHub** below the install options, or open the marketplace repository if the pane has neither. In the plugin's directory, match your question to a file:

| Question | Read |
| :- | :- |
| What command does each hook run? | `hooks/hooks.json` |
| What command or URL does each server use? | `.mcp.json` |
| What executables ship with the plugin? | Every file in `bin/` |